**Getting a paused workflow run to continue**

To resume a workflow run that paused on spending, raise the session's budget or remove it. This applies to Claude Managed Agents, which is in beta, where a workflow run executes an agent-written program that coordinates other agents in the background. The pause happened because the session hit its budget, which moves a run from running to idle. If the run stays idle after the change, check whether an interrupt also paused it, because the budget change resumes only runs without that second cause.